Claude Fable 5 is used at JetBrains for long-running agentic-coding experiments, CTO Vladislav Tankov told Anthropic in August 2026. An agent running the model receives specifications as text and images and implements sophisticated apps resembling an IDE (integrated development environment). The agent can also generate specifications from an existing app. Tankov said that joining these two components lets JetBrains rewrite an app from one runtime, framework or language to another in a nearly black-box setup.